**Each prompt should be a prefix of the next**

In a healthy cached conversation on the Claude API, the prompt of request 7 reappears byte for byte at the start of request 8, followed by the new turn. Extra content at the tail is legitimate, while a mismatch in the overlap is what invalidates the cache, starting at the earliest mismatch. To test for it, record complete request bodies, remove the `cache_control` markers and compare neighboring pairs, a technique known as payload diffing.